`anthropic.types.beta`, `anthropic.tools.browser`, and `anthropic.tools` each supply part of a custom Python driver for Claude's browser use tool (the toolset class is in beta). The first holds the input types and the tab entry type, the second holds the base class with its result, state, and context types, and the third holds `ToolError`.

```python
from anthropic.tools import ToolError
from anthropic.tools.browser import (
    BetaAbstractBrowserToolset20260801,
    BetaBrowserNavigateResult,
    BetaBrowserState,
    BetaScreenshotResult,
    BetaToolsetCallContext,
    BetaURLContext,
)
from anthropic.types.beta import (
    BetaBrowserLeftClickInput,
    BetaBrowserNavigateInput,
    BetaBrowserScreenshotInput,
    BetaBrowserStateTabEntryParam,
)
```